**Experienced network admin here. In Claude for Government, can an allowed site redirect Claude to a host we haven't allowed? And are allowlist entries matched on resolved IP?**

In Chat and Cowork, two of the ways to work with Claude in Claude Desktop, every web page fetch is checked against your agency's egress allowlist before the request goes out. Redirects are checked again on each hop, so every destination in a redirect chain faces the same allowlist test as the first URL.

Matching is by name, not by the address that a name resolves to. You manage the entries under **Allowed network hosts** on the Config page.